**Three stages in reviving Era Online with Claude Code**

Era Online is a 1999 MMORPG (massively multiplayer online role-playing game) that was written in Visual Basic 6. One person, with Claude as collaborator, brought it back. That project is the topic of a Code w/ Claude 2026 session titled "Era Online: Resurrecting a 1999 MMORPG with Claude Code", whose description gives the work as a sequence of three stages.

1. **Exploration came first.** Claude was left to explore the original game before the other stages began.
2. **Tool-building came second.** Having explored the game, Claude built its own tools.
3. **The port came last.** The game was ported, meaning moved from its original technology, to a modern stack. By the session description's account, this took place "with remarkably little friction".

The order of these stages matches the lesson that the session presents, which is that front-loading context-building makes Claude "dramatically more effective downstream". Context-building is the work of gaining an understanding of a project, front-loading means doing that work early, and downstream refers to the tasks that follow it. In the Era Online sequence, exploring the 1999 game stood at the front and the port to a modern stack stood at the end.

Both the low-friction result and the claim about effectiveness are statements made in the session's description, which speaks of Claude in general and gives no model version.